Mark-to-market reevaluations and impairment write-downs are created the same way in TRES Finance and differ by one flag: `isImpairment` is `false` for the standard mark-to-market kind and `true` for a write-down. The flag sits beside `unitPrice`, `timestamp`, `assetClassId` and `currency` in a `ReevaluationObjectType` object. The tres-cost-basis skill of the TRES Finance plugin for Claude Code sends a list of these objects, and receives `reevaluationIds` back, through `createReevaluation`.

```json
{
  "reevaluations": [
    {
      "unitPrice": "45000.00",
      "timestamp": "2024-12-31T23:59:59Z",
      "assetClassId": 1,
      "currency": "USD",
      "isImpairment": false
    }
  ]
}
```